**Comparing the Three Staffing Groups for an AI Agent Program**

Anthropic's financial services guide to building autonomous AI agents suggests staffing in three groups, sized in full-time equivalents (FTE).

| Group | Role | FTE | Experience sought |
|---|---|---|---|
| Core technical team | AI/ML Engineer | 1-2 | LLM experience, Python, some financial markets knowledge |
| Core technical team | Cloud Engineer | 1 | AWS certified, financial services cloud experience |
| Core technical team | Integration Developer | 1-2 | Capital markets systems, FIX protocol, REST APIs |
| Core technical team | Platform Engineer | 1 | DevSecOps, financial services compliance |
| Business stakeholders | Business Analyst | 1-2 | Front/middle office experience, process documentation |
| Business stakeholders | Product Owner | 1 | Trading/banking operations, agile delivery |
| Business stakeholders | Training Lead | 0.5-1 | Financial services training, change management |
| Risk and compliance | Model Risk Manager | 0.25 | SR 11-7 expertise, quantitative background |
| Risk and compliance | Compliance Analyst | 0.25 | FINRA/SEC regulations, AI governance |
| Risk and compliance | Information Security | 0.25 | Financial services security, cloud security |

The groups differ most in commitment. Every technical role is at least one full position, the business roles range from half a position to two, and each risk and compliance role is a quarter of a position.

This mix matches the guide's advice for Phase 2 of its roadmap, strategic expansion, in which an institution builds an AI team combining technologists with business experts because the best agents come from teams that deeply understand both domains. Phase 2 is also when agents are connected to more systems, including market data feeds, CRM systems and risk databases. System connectors and API development are the listed responsibilities of the integration developers.